A junior associate is told to bring "a one-pager" on a prospective client to the afternoon meeting. A colleague calls the same document a company profile, and he is unsure whether these are different things to ask Claude for. He also expects his manager to ask where the numbers came from.

With the S&P Global plugin for Claude, one skill handles both phrasings. The description of the `tear-sheet` skill says to use it whenever the user asks for a tear sheet, a company one-pager or a company profile, so he can use whichever term his office prefers. The skill generates professional company tear sheets. As for provenance, the figures are S&P Capital IQ data, reached via the Kensho LLM-ready API MCP server, and that is the answer he can give his manager.